**The turn-scoped system message as a reminder**

A turn-scoped system message is the form that the reminder takes in the Claude Platform example "Reminding a quiet agent to send progress updates". The message asks Claude for a progress update, which is a short note written before a tool call (beta) by supported models such as Claude Sonnet 5.5, Claude Opus 5.6 and Claude Mythos 5.2. The application sends it in connection with a count of tool-calling steps that had no update. Asking in the system prompt is the other documented way to get more notes.